Some of a role's permissions concern the whole organization and others concern a single connector, and a developer building an internal dashboard needs to sort them by what they target. He is reading them through the `anthropic_beta_rbac_role_permissions` data source of the Anthropic Terraform provider (public beta), where each entry in the `items` list has a `resource` attribute saying what the permission applies to.

The provider's documentation describes `items.resource` as a tagged union: `type` names the kind of resource and determines which identifier fields are present. The nested read-only attributes under `items.resource` are `all_connectors`, `connector`, `connector_scope`, `connector_tool` and `organization`. Since the identifier fields depend on the kind of resource, the dashboard cannot expect one fixed set of fields on every entry, and those five kinds are the natural groups for sorting.